# `enabled` versus `defer_loading`: two switches compared

Every tool on a remote Model Context Protocol server has two boolean options when Claude reaches it through the MCP connector, a beta feature of the Messages API. They are set in the `mcp_toolset` object in the request's `tools` array, and they answer different questions.

| | `enabled` | `defer_loading` |
| --- | --- | --- |
| Controls | Whether the tool is on | Whether its description is held back from the model initially |
| Default | `true` | `false` |
| Valid in `default_config` (whole toolset) | Yes | Yes |
| Valid in a `configs` entry (one tool) | Yes | Yes |

Deferring a tool does not disable it. The `defer_loading` option is meant for use with the tool search tool, which searches across large tool sets.

Each option resolves separately. If `default_config` is `{"defer_loading": true}` and `configs` is `{"search_events": {"enabled": false}}`, then `search_events` takes `enabled: false` from its own entry and inherits `defer_loading: true`. Its sibling tools come out enabled and deferred.

That independence allows an allowlist and deferred loading to share one toolset:

```json
{
  "type": "mcp_toolset",
  "mcp_server_name": "google-calendar-mcp",
  "default_config": {"enabled": false, "defer_loading": true},
  "configs": {
    "search_events": {"enabled": true, "defer_loading": false},
    "list_events": {"enabled": true}
  }
}
```

| Tool | `enabled` | `defer_loading` |
| --- | --- | --- |
| `search_events` | `true` | `false` (own entry) |
| `list_events` | `true` | `true` (inherited) |
| Any other tool | `false` | `true` (inherited) |

Here `search_events` overrides both fields, `list_events` overrides only one, and the tools left unnamed stay disabled.